**Which side configures the pairing of a skill and a subagent in Claude Code**

When a skill should run inside an agent of your choosing, with its content injected there, the configuration goes on the skill:

```yaml
context: fork
```

When a subagent should keep control of its system prompt and pull skill content in, the configuration goes on the subagent:

```yaml
skills:
  - error-handling-patterns
```

These two Claude Code mechanisms are inverses of each other. What they have in common is that your conversation history is not given to the subagent when it starts.